When a task needs more output than the 128K tokens that Claude Opus 5.5 allows on the synchronous Messages API, the Message Batches API offers a beta limit of 300k output tokens. Eight other models reach the same batch limit: Claude Opus 4.6, Opus 4.7, Opus 4.8, and Opus 5; Claude Sonnet 4.6, Sonnet 5, and Sonnet 5.5; and Claude Haiku 5.5. The beta header that enables it is `output-300k-2026-03-24`.